The both-directions coverage check in Claude Platform's eval health checklist guards against one-sided test sets. An eval asking "does the agent search when it should" also needs cases asking "does the agent not search when it shouldn't." Without the second group, an agent that always searches gets a perfect score. One-sided evals produce one-sided optimisation, and the requirement extends to refusals, tool use and escalation.